**Which columns of my plugin dashboard go blank if the key drops?**

*I render plugin version data from the Plugins API in an internal admin page. Before testing an outage of our customer-managed encryption key on Claude Enterprise, I'd like the exact list of fields to make nullable.*

Plan for five. In addition to a version's files, the customer-managed encryption key encrypts these fields:

- `display_name`
- `description`
- `manifest_version`
- `release_notes`
- `components`

The Plugins API returns all five as `null` while the key is unavailable, and it returns every other field as usual. Reads and lists normally still succeed in that state, although they can return `503`. The `null` values can appear on every plugin and version in a response, so label such a cell "unavailable" instead of "none declared".